**Where can I study MCP transports?**

*STDIO vs StreamableHTTP in MCP. Any Claude Academy lessons?*

Yes. Open the Claude Academy course "Model Context Protocol: Advanced Topics" and go to its second part, "Transports and communication". Five lessons make up that part:

1. "JSON message types"
2. "The STDIO transport"
3. "The StreamableHTTP transport"
4. "StreamableHTTP in depth"
5. "State and the StreamableHTTP transport"

STDIO is named in one lesson title and StreamableHTTP in three: a lesson on the transport, an in-depth lesson, and a lesson about state. Ahead of both transports comes the lesson on JSON message types, which opens the part.